**What progressive disclosure saves in Agent Skills**

Progressive disclosure, the tiered loading strategy of Agent Skills, keeps an agent's base context small while still giving the model access to specialized knowledge on demand. Take an agent with 20 installed skills. It does not pay the token cost of 20 full instruction sets upfront. Full instructions cost tokens only for the skills that are actually used in a given conversation.